`inferenceIdpOidc` is a Claude Code setting that lets developers sign in with their company accounts when their requests go through an LLM gateway. It requires Claude Code v2.1.347 or later. Include it when two conditions both hold: the organization distributes its configuration through managed settings, and the gateway accepts tokens from the organization's identity provider.